**Testing a moderation pipeline against labeled samples**

Content moderation means checking content against a written policy before it goes out and then deciding what happens to it: publish it, reject it, or send it to a human reviewer. The cookbook "Content policy enforcement with Claude", found in `capabilities/content_moderation` of the anthropics/claude-cookbooks GitHub repository, includes an evaluation that checks a pipeline's decisions against known answers.

The known answers come from labeled samples, each of which carries an expected label. The cookbook has three domains, and each keeps its samples in a file that follows the pattern `data/<domain>/samples.jsonl`. The evaluation sends the samples of all three domains through the full moderation pipeline and compares every decision with the label expected for that sample.

The code under test is the cookbook's own. The evaluation draws on `engine.py` and `pipeline.py` from the cookbook folder, and these are the same modules that the cookbook's guide imports. A reader who follows the guide and then runs the evaluation is therefore working with the same two modules in both places.

The rules reach the pipeline by two routes. One domain, ad_creatives, is evaluated with a ruleset written by hand and stored in `data/ad_creatives/rules.golden.json`. The remaining two domains are compiled by Claude on the first run, and what Claude compiles is cached under `evaluation/compiled/`. A single evaluation thus covers one domain with hand-written rules and two domains compiled by Claude.